**Answers from the Morning Consult plugin in Claude come with sample sizes, correct?**

Correct, according to the Morning Consult listing in the Claude Marketplace. It states: "Every answer is grounded in real survey data, with sample sizes and methodology included." The claim has three parts. Answers rest on real survey data, they include the sample sizes, and they include the methodology as well. The listing also says what this is meant to do for users: it helps teams make faster decisions and get more value from the data and research that they already trust. Both the grounding claim and the benefit are the listing's own description of the plugin.